Stakeholder mapping is the second step of `generate-account-plan`, a command in the partner-built Common Room plugin from anthropics/knowledge-work-plugins. The command instructs Claude to fetch the top 5 contacts at the company, sorted by member score descending, so the highest score comes first. Claude then classifies each of those contacts into one of five categories: Champion, Economic Buyer, Influencer, End User or Unknown.